Inject-then-strip reminders and re-rendered tail state are Tier 2 causes of preserved-thinking breaks on the Claude API. A reminder added for one turn and removed later, or end-of-conversation state rewritten every turn, edits content already sent, so models such as Claude Fable 5.1 lose the `thinking` blocks after it or the request fails. Both are fixed once by the append-only recipe, which changes nothing already sent. Tail state in particular goes in as new turns.